**Q: Since IT changed our Claude Desktop policy, some git commands that Claude runs in my Code sessions fail, although they work fine in my own terminal. What broke?**

The likely cause is `blockReadsOutsideWorkingDirectories`, a Claude Desktop key that limits reads outside the working directories (the session's folder plus any allowed roots). With it on, sandboxed shell commands can still read your main git configuration files, such as `~/.gitconfig`. Other home-folder files outside the working directories are hidden, including:

* `~/.ssh`
* Stored git credentials
* Included git configuration files
* Signing keys
* The target of a symlinked git configuration file

Any git operation that needs one of those files fails in the session. It keeps failing until you re-open the paths in your own Claude Code settings, for example with `sandbox.filesystem.allowRead`.